**Which role and block carry tool output to Claude?**

Output from a tool reaches Claude through a `user` message in the Messages API. Consider a Python program that created a calendar event after Claude's `tool_use` block asked for it:

```python
result = {"event_id": "evt_123", "status": "created"}
message = {
    "role": "user",
    "content": [
        {"type": "tool_result", "tool_use_id": tool_use.id, "content": json.dumps(result)}
    ],
}
```

The ID is copied from the original call because the two have to match. The block that bundles this ID with the serialized output is the `tool_result` block.